# Session Walkthrough: One Claude Code Conversation Across Two Directories

Priya has spent the morning in Claude Code renaming fields in a backend service. The client code that reads those fields lives in another directory, and she wants Claude to keep the morning's discussion when she moves there.

She types `/cd` and part of the path. Claude Code shows matching directory suggestions, and she presses `Tab` to accept one:

```
/cd ../client
```

The session now has a new working directory, and the conversation is intact.

A few edits later she cannot recall one of the new names. The question concerns the current session but does not belong in its history, so she asks it as a side question, which adds nothing to the conversation:

```
/btw what did we rename the customer ID field to?
```

By afternoon the conversation is long. She runs `/context` and gets a colored grid of context usage, along with optimization suggestions about context-heavy tools, memory bloat, and capacity warnings. Because she uses fullscreen mode, the per-item breakdown is collapsed to keep the grid visible, so she expands it:

```
/context all
```

Had the conversation exceeded the context window, the output would have included a warning stating how far over the limit she was and which command frees space.

The client work still depends on the backend decisions, so `/clear`, which starts a new conversation with empty context, is the wrong tool. She summarizes the conversation with `/compact` and supplies optional focus instructions:

```
/compact keep the list of renamed fields and the client files still to update
```